Halfway through setup, a privacy program manager is asked for a contract template that sits on a drive she can't reach today. She worries the conversation will race past it. The cold-start-interview skill of the privacy-legal plugin (anthropics/claude-for-legal) separates two kinds of question. Quick tap-through ones cover controller vs. processor and regulatory footprint. Others need typing or an upload: the privacy policy, data processing agreement (DPA) template, reference privacy impact assessment (PIA), DPA negotiating positions, and the systems list for data subject access requests (DSARs).

For the second kind, the skill tells Claude to say "This one needs a typed answer — I'll wait." and not move on until the user responds. For seed documents (policy, DPA template, reference PIA), she can paste the contents, share a file path or URL, or say "skip for now," and the gap is flagged in her practice profile.